**Troubleshooting a proposal deck that Claude generated**

*A price or case study statistic does not match current figures.*
Claude pulls numbers from several documents at the same time, and one of them may be an outdated version of a file. Open the source documents in Google Drive and check the pricing slide and every quoted result against them. Do this before the client sees the deck, even when nothing looks wrong.

*Text is cut off or shapes sit on top of each other.*
Add layout instructions to the prompt. Ask Claude to size text conservatively so nothing gets cut off and to verify that no elements overlap. The same design direction can set the tone for your audience, request premium typography in place of default fonts, and call for brand colors.

*The look is not what you pictured.*
If you described the style only in words, share a past deck that has the appearance you want. A style reference Claude can see communicates the look better than a written description.

*The story feels disjointed, or layouts need a lot of repair.*
Raise the effort level in the model menu. When Claude must combine discovery notes, an RFP (request for proposal) and past proposals, higher effort gives it time to plan how the pieces fit and to reason more carefully about visual hierarchy and slide structure. The gain in polish is noticeable on decks with data visualizations or complex information.

*One slide is overcrowded.*
Send a follow-up aimed at that slide alone. For a dense pricing slide, ask Claude to show the implementation fee and the annual subscription as separate line items, move support details to a smaller note at the bottom, and keep the layout consistent with the other slides.